An operator looking for the audit events or operational logs of Claude apps gateway should know that the gateway sends both to stderr, and that the compute platform determines how they reach Amazon CloudWatch. When the gateway container runs on Amazon ECS with AWS Fargate, as in the example AWS deployment, delivery is the job of the `awslogs` driver. The place to read the output is the CloudWatch log group named `/ecs/claude-gateway`.